**Setting `annotations` in TypeScript and Python**

`annotations` is where an MCP tool declares hints for the host, and the `build-mcp-server` skill's tool-design reference (`mcp-server-dev` plugin) shows it in two languages. TypeScript uses a field of `server.registerTool`:

```typescript
server.registerTool("delete_file", {
  description: "Delete a file",
  inputSchema: { path: z.string() },
  annotations: { destructiveHint: true, idempotentHint: false },
}, handler);
```

Python passes it to `@mcp.tool`:

```python
@mcp.tool(annotations={"destructiveHint": True, "idempotentHint": False})
def delete_file(path: str) -> str:
    ...
```

The reference advises marking every read tool `readOnlyHint: true`, paired with the read/write split advice in `build-mcpb/references/local-security.md`.